If breakout rooms cannot start in a Zoom Windows Meeting SDK app because no users have been assigned, the matching error is code 6, named `BOControllerError_NO_ONE_HAS_BEEN_ASSIGNED`. An unknown breakout room error has a much higher number, 100, and is identified as `BOControllerError_UNKNOWN`. The Zoom plugin for Claude lists these two as the last rows of the error table in its breakout rooms example.